Consider a team with two installs of a Claude Enterprise MCP tunnel, both on release 3.0.0 or later and both deployed with Helm. One uses a server certificate that the team supplied, and the other does not. They need different commands to print the certificate authority (CA) fingerprint. The install with the team's certificate is fingerprinted from the `ca.crt` of the CA that signed its deployed `tls.crt`, and the deployment type plays no part. The second install uses the Helm command. Had it run on Docker Compose, it would use the Docker Compose command.